**My pilot of 8 cases took 6 minutes from start to finish, and the full Claude eval has 80. What do I tell the person approving the run?**

Scale the measured time with `(pilot wall-clock) × (N cases / M pilot cases)`. With M = 8 and N = 80, that is 6 × (80 / 8) = 60 minutes. Then state the scope in a single line of the form "N cases × R reps on `<model>`, ~Z minutes", filling in your rep count (repetitions per case) and model name, and start once they say yes. Z always comes from an end-to-end timing of the pilot, never from intuition. If the approver asks about cost or sets a budget, replace the one-liner with a full estimate from the pilot's `usage`.